**A crashed tool still owes the session an answer**

If a ticket-lookup tool throws and its thread dies in silence, the call in the Claude Managed Agents session goes on waiting. A Python client for async tools therefore catches the exception and reports it: the tool's name, the word "failed" and the error text, flagged as an error. The agent sees that wording. An empty return value is replaced with "(no output)" and isn't flagged. Either way the reply is a `user.custom_tool_result`.

```python
client.with_options(max_retries=100).beta.sessions.events.send(session.id, events=[{
    "type": "user.custom_tool_result",
    "custom_tool_use_id": call.id,
    "content": [{"type": "text", "text": f"{call.name} failed: {error}"}],
    "is_error": True,
}])
```